**Troubleshooting: common situations with Anthropic's AI for Science Program**

The AI for Science Program provides free credits for Claude API use to researchers in academia and nonprofit organizations. These entries cover situations that applicants and participants run into.

**"I applied and have not received a reply."**
Anthropic receives a substantial number of applications and does not send individual responses to unapproved submissions. All entries are still reviewed carefully. A missing personal reply is consistent with how the program handles submissions that it does not approve.

**"I can't start my experiments until I'm accepted."**
Acceptance is not a gate to the API. Anyone who creates a Claude Console account can use the Claude model family via API right away, with no prior contact with Anthropic. The program supplies free credits, and an applicant who cannot wait can purchase API credits in the meantime.

**"My award isn't doing anything in the Claude web app."**
This is expected. AI for Science credits are for API use with the standard Claude model suite, and they do not apply to the web app. Run the funded work through the API.

**"Our research program has changed a lot since we were approved, and the allocation no longer matches it."**
When a program's needs shift significantly over time, the route is to submit an updated application. That opens a discussion of potential adjustments to the credit allocation; a change is possible but not promised.